The Common Room connector for Claude includes reporting among the capabilities in its Claude marketplace listing. It can report on the activity of the user's team, and it can tie that activity to pipeline, the sales term for potential deals in progress. The listing puts this in a single sentence: "Report on your team's activity and tie it to pipeline."